**Audio capture in a Zoom meeting bot**

A meeting bot is a headless application that joins a Zoom meeting as a participant. The meeting-bots use-case guide in the partner-built Zoom plugin for Claude (anthropics/knowledge-work-plugins repository) captures sound through a delegate class: the bot subclasses `IZoomSDKAudioRawDataDelegate` from the Zoom Meeting SDK, and the SDK calls its methods as audio arrives. The subscription is made after the bot has joined the meeting.

```cpp
class AudioRawDataDelegate : public IZoomSDKAudioRawDataDelegate {
public:
    void onMixedAudioRawDataReceived(AudioRawData *data) override {
        transcriptionService.process(
            data->GetBuffer(),
            data->GetBufferLen(),
            data->GetSampleRate()
        );
    }

    void onOneWayAudioRawDataReceived(AudioRawData* data, uint32_t node_id) override {
        speakerIdentifier.process(node_id, data);
    }
};

auto* pRawDataHelper = GetAudioRawdataHelper();
pRawDataHelper->subscribe(new AudioRawDataDelegate());
```

Two callbacks carry two views of the meeting. `onMixedAudioRawDataReceived` delivers the audio of all participants mixed together, as 16-bit PCM in mono, sampled at 16kHz or 32kHz. The guide hands the buffer, its length and its sample rate to a transcription service. `onOneWayAudioRawDataReceived` delivers an individual participant's audio along with a `node_id`, and the guide describes that stream as useful for speaker identification.

The audio helper appears again when the bot leaves. In the guide's graceful disconnection, `GetAudioRawdataHelper()->unSubscribe()` comes first and stops the raw data subscriptions. Next the bot calls `StopRawRecording()` on the recording controller if recording is active, then `m_meetingService->Leave(LEAVE_MEETING)`, and finally it waits for `onMeetingStatusChanged(MEETING_STATUS_ENDED)`.